**Which Compliance API review endpoint fits the job?**

This guide covers three tasks in the review endpoints of the Claude Platform's beta Compliance API and the call that suits each one.

*You need to see the message that Anthropic flagged.* Use Get Review Item. A review item is a message that Anthropic flagged for your organization to review, and the endpoint returns it together with its request and response. Check one condition first: was the message recorded with a user profile? If it was, send the profile's ID in the `anthropic-user-profile-id` header.

```
GET /v1/compliance/review/items/{item_id}
anthropic-user-profile-id: <profile ID>
```

*You have a notice ID and want that notice.* Use Get Review Notice. Review notices are Anthropic's notices to organizations, and this endpoint reads exactly one, chosen by the `notice_id` in the path.

```
GET /v1/compliance/review/notices/{notice_id}
```

*You have reached a conclusion on a review case.* Use Respond to Review Case, which sends your conclusion on the case named by `case_id`.

```
POST /v1/compliance/review/cases/{case_id}/respond
```

Of the three calls, only this one is a POST, and only this one alters anything. Sending the response closes the case, and once a case is closed it can't be reopened. Fetching an item or a notice is a read, so those calls can come first, while the response belongs at the point where your conclusion is final.